**`text`, `tool_use`, `thinking` and `compaction` blocks in the Claude Cookbook agent loop**

`text`, `tool_use`, `thinking` and `compaction` are the four block types that the Claude Cookbook's context engineering agent loop (Python) preserves when it rebuilds Claude's assistant message for the next Claude API request. A `tool_use` block keeps `id`, `name` and `input`. A `thinking` block keeps both `thinking` and `signature`. A `compaction` block keeps its summary in `content`.

```python
if block.type == "text":
    serialized.append({"type": "text", "text": block.text})
elif block.type == "tool_use":
    serialized.append({"type": "tool_use", "id": block.id,
                       "name": block.name, "input": block.input})
elif block.type == "thinking":
    serialized.append({"type": "thinking", "thinking": block.thinking,
                       "signature": block.signature})
elif block.type == "compaction":
    serialized.append({"type": "compaction", "content": block.content})
```